`browser_toolset_20260801`, the browser use tool on the Claude API, leaves tab tracking to the application that runs the browser. Your code is the authority on which tabs exist, it hands out every `tab_id` that Claude uses to address them, and it reports them in a content block of type `browser_state`. Claude never receives that block directly. The API converts its `tabs`, along with any download entries in `state_changes`, into text, and that rendered text is all Claude reads of it.